**Q: I wanted to drop the folder restriction in Claude Desktop, so I deleted every entry from Allowed workspace folders in the Enterprise Admin Console. Doesn't an empty list mean anything goes?**

It means the opposite. When you remove the last entry from a saved **Allowed workspace folders** list, the list stays set and empty, so it allows no folders at all. To lift the limit, select **Not set** in the same row.

**Allowed plugin MCP servers** behaves the same way. Removing its last saved entry leaves a list that allows none, and selecting **Not set** in that row removes the restriction. Use the empty list only when you intend to allow nothing.